# /feedback in the Claude Code CLI on a cloud provider

`/feedback` is the command to run first when the Claude Code CLI has a problem on a cloud provider, for instance after a move from Claude Enterprise.

```
/feedback
```

On a cloud provider, it writes a local archive, and nothing leaves the computer until the user sends that file. The contact for these problems is the organization's Anthropic account team.